Numbers come first, where possible, in the Page 1 bullets of an equity research initiation report drafted with Anthropic's equity-research plugin. The wording of the instruction to Claude is: "Lead with numbers and quantification where possible. Use "vs." not "versus". Be specific and concrete." This style guidance belongs to `assets/report-template.md`, the report template of the initiating-coverage skill in the anthropics/financial-services GitHub repository.